**Briefing: analysis and configuration through the Ninout connector**

Subject: the official Claude marketplace connector for Ninout, the platform that powers Ask One, CREATIVE SURVEY, and Fan Fan Fan.

Summary: Beyond building new forms, the connector lets Claude study forms that already exist and the answers they collect. All of this takes place in conversation, without an admin screen, as does designing, building, and publishing.

Analysis of existing forms: Claude can examine how a current form is structured and how its branching works. A team that inherits a form with many conditional paths could ask Claude in chat to analyze it.

Analysis of responses: After responses have been collected, Claude can aggregate and analyze them directly in the chat.

Configuration options: Four kinds of form settings can be configured through Claude with this connector:

- AI-assisted input support
- external data lookups
- webhook notifications
- integrations with external services

Prerequisites: Before any of this is available, the organization or user must hold an account for Ask One, CREATIVE SURVEY, or Fan Fan Fan. A contract for the Ninout MCP option is required as well.

Key point for planning: the same connector covers the form's design and publication, its settings, and the analysis of both its structure and its results.